**Is `xhigh` just a new name for the `max` effort level in Claude Code?**

No, they are separate levels. Claude Code 2.1.111 added `xhigh` as an effort level for Claude Opus 4.7, placed between `high` and `max`. Effort is the setting used to tune speed against intelligence.

At that release there were three ways to select `xhigh`: the `/effort` command, the `--effort` flag, and the model picker. The level was added for Opus 4.7 specifically, and the 2.1.111 release notes state that other models fall back to `high`.